An unsaved edit to a file in the **Code** tab can outlast quitting Claude Desktop on third-party (3P), provided the app is version 19.28495.1 or later. It is kept for a limited time: after 14 days the edit has expired, and the app removes it at its next start. The text of the edited file is held in `Local Storage/` inside the application-data directory.